Dmitri added a per-user process cap to the startup script on a shared analytics server, hoping to fence in the Claude Code sessions that run there. A nightly report job under the same account then started failing whenever sessions were busy.

The behavior follows from how `ulimit -u` works for a runner in a Claude Code self-hosted environment, which is in public beta on Team and Enterprise plans. You set it in the shell or service that starts the runner, and it counts threads as well as processes. Its scope is not the runner alone: everything on the host running as the runner's user ID shares it, including Dmitri's report job. It also isn't enforced for root, so a runner started as root gets no cap from it.

For a narrower scope, `TasksMax` limits one systemd unit and Docker's `--pids-limit` limits one container.